Everything looks right on paper for a greenhouse-scheduling assistant: the service account is the correct one, and the client ID matches the app. Still, the call that should disconnect a departing nursery is refused with `403`, and so is a plain lookup of the nursery's state.

Examine the token itself. In Linked billing, part of the Claude Platform OAuth Beta Service, the status check (`GET /v1/user_profiles/{id}`) and the unlink endpoint (`POST /v1/user_profiles/{id}/unlink`) authenticate as the app's operator service account. Both return `403` when the token of that account is limited to one session, even though the account is the right one.

Make these two calls with an operator service account access token that has no such limit. It comes from Workload Identity Federation, through a federation rule with the `workspace:developer` scope, which is the default.